**Does Cox Communications have a dedicated AI group, and what was it told to deliver?**

It does. Cox Communications created its Center of Excellence for AI in 2024, and Eric Pace, the company's Head of AI, leads it. In Anthropic's Q&A of June 25, 2026, Cox president Mark Greatrex said he asked for three things:

1. AI to accelerate profitable revenue growth.
2. AI to step-change customer experience.
3. AI to take real cost out of operations.

Greatrex singled out the first item, calling profitable revenue growth the company's "number one priority."